**Q: We deliberately export scans at 1075x1520 to stay below 1568 px, yet field boxes from a standard-tier Claude model bunch toward the top left. What did we miss?**

You missed the token cap. Standard-tier models (all Claude models other than Claude 4.7 and later) allow a 1568 px long edge and also 1568 visual tokens, counted as `ceil(width / 28) * ceil(height / 28)`. Your scan costs 39 * 55 = 2145 tokens, so Claude resizes it to 924x1307 (1551 tokens) and reports positions on that smaller image. Either export at 924x1307 and use the coordinates as they come, or clamp them to that size and multiply x by 1075/924 and y by 1520/1307.